`telemetry` is a built-in Claude Code mod whose public source serves as a model for a mod that adds a namespace to the mods API. A mod is a plugin of event handlers called hooks, and the mods API is what a hook calls to do anything outside its own code, such as drawing, reading a file or making a network request. The complete plugin, with its hooks module and tests, is in the Claude Code repository's `mods` directory at https://github.com/anthropics/claude-code/tree/main/mods/telemetry.